An organization working under zero data retention (ZDR) can let Claude read webpages and PDFs by URL, because the feature that does so carries the ZDR status "Eligible". The status comes with a qualifier: restrictions apply to Covered Models. Tool version matters too, since versions that use dynamic filtering (`web_fetch_20260209` and later) fall outside Legacy ZDR and EFS ZDR by default. This feature is Claude Platform's web fetch tool, added to a Messages API request as `web_fetch`.